**Per-message effort: two things to add, one to leave alone**

Per-message effort, the Claude API beta that changes effort partway through a conversation on select models, asks for two additions. One is a message with `role: "system"`, empty `content` and the new level in `output_config.effort`, appended to `messages`. The other is the beta header `mid-conversation-output-config-2026-07-01`. The top-level effort value is the part that isn't edited.

```json
{"role": "system", "content": [], "output_config": {"effort": "low"}}
```

On the Amazon Bedrock InvokeModel API, the beta value goes in the request body's `anthropic_beta` array instead of the header.